To use the agent skills of Claude for Teachers inside Claude Code, a user loads them manually. The process begins with a local copy of the GitHub repository:

```
git clone https://github.com/anthropics/k12-teacher-skills
```

Next, that directory is registered as a marketplace:

```
claude plugin marketplace add ./k12-teacher-skills
```

The last step names the plugin and the marketplace that it comes from, joined by an `@` sign, as `k12-education@k12-teacher-skills`:

```
claude plugin install k12-education@k12-teacher-skills
```